**Q: In the email-agent demo from anthropics/claude-agent-sdk-demos, I assumed each custom React component owns and updates its own data. Is that how it's meant to work?**

No, the design splits those two jobs. The demo's UI State and Components System keeps state management (the data) apart from rendering (the presentation). Actions and listeners are the parts that update the state, and components are the parts that visualize it. In code, an action or listener reads and writes through its context:

```typescript
const state = await context.uiState.get<MyState>(stateId);
await context.uiState.set(stateId, newState);
```

A component receives the current data as its `state` prop and draws it. When a user interaction should change something, the component calls its `onAction` prop to trigger an action.